**Q: I want to feed the markdown body of my plugin's settings file back to Claude as a prompt. Splicing it into a JSON string with `echo` is as safe as any other method, isn't it?**

A: No. The plugin-settings parsing reference in the plugin-dev toolkit for Claude Code shows an `echo` version that concatenates strings, then marks as important that `jq -n --arg` gives safer JSON construction with user content. In both versions, the JSON has `"decision": "block"` and carries the body as `"reason"`. The body is the markdown after the second `---` marker in `.claude/plugin-name.local.md`.

```bash
PROMPT=$(awk '/^---$/{i++; next} i>=2' "$FILE")

jq -n --arg prompt "$PROMPT" '{
  "decision": "block",
  "reason": $prompt
}'
```

Here `$FILE` is the path to the settings file, and `--arg prompt` passes the body to `jq` as `$prompt`.